Microsoft sign-in for Claude for Microsoft 365, which connects to Foundry or a gateway with the Office work account, is available only where Office itself signs in for the add-in. Admins shouldn't rely on it in Excel, PowerPoint, or Word on the web, or in versions of Office that don't support nested app authentication. In those places, members enter a gateway token or Foundry key in the form, and it doesn't renew. If the gateway or Foundry resource takes only Microsoft Entra tokens, those members have no lasting way to connect.